A connection to megascenes.com is provided by a component called Megascenes Vocal Remover, and a second component, `vocal-remover`, is packaged alongside it. These two are the items listed under "What’s included" for a Claude marketplace plugin that splits songs from a MegaScenes library. Together they make up Vocal Remover, from the developer MegaScenes.